**Inherited a Java repo that references `VertexBackend`. Which guide gets me installed and sending requests?**

`VertexBackend` is the Anthropic Java SDK's client for Claude Models on Google Cloud (Google managed), the offering in which Google operates Claude models as part of Google Cloud's Agent Platform. The guide for it covers installing an SDK and making your first request:

https://platform.claude.com/docs/en/build-with-claude/claude-models-on-google-cloud/google-managed

On this offering, `model` goes in the URL, `anthropic_version` goes in the request body, and your project needs the Agent Platform API, `aiplatform.googleapis.com`, enabled. Had the Java code used `GoogleCloudBackend`, it would point to Claude Models on Google Cloud (Anthropic managed), whose separate guide begins with account setup.